A university's IT group is connecting Claude to its course catalog tools. Months ago, during a trial, someone made a signing root for this purpose, and it expires in 60 days. The administrator assumes that an unexpired certificate is good enough.

Whether that holds depends on the certificate option chosen for the MCP tunnel in Claude Enterprise. Every certificate authority (CA) certificate must be within its validity period. The option named **Your own CA** adds a second condition: more than 90 days of validity must remain. That extra condition applies only to **Your own CA**, while the general validity rule also covers the **Your own server certificate** option.

With 60 days left, the trial root is within its validity period but fails the **Your own CA** rule. An administrator on that option needs a CA with more than 90 days remaining.